**Assessing Readiness for Code Modernization**

Chapter 07 of Anthropic's guide The Code Modernization Playbook, titled "Getting started with code modernization," holds that technical expertise alone does not make a modernization succeed. The work also demands strategic planning and an honest assessment of organizational capabilities. Before starting, an organization must understand its current state, its available resources and its potential roadblocks, so that the effort delivers business value rather than creating additional technical debt.

The playbook offers two signals for judging whether the investment will deliver sufficient value. The first is how engineering time is divided. As a general rule of thumb, a team that spends more than 40% of its time on maintenance rather than new feature development has a clear indicator that modernization could dramatically improve its productivity.

Staffing is the second signal. Hiring and onboarding engineers for legacy technologies can be difficult. When recruiting takes months and new hires require extensive training on obsolete languages, the playbook says, the cost of maintaining the status quo often exceeds the modernization investment.

For placing an organization's practices on a longer path, the playbook presents a modernization maturity model. Organizations typically progress through four distinct levels, and each level builds on the previous one, adding capabilities for more sophisticated approaches. In the playbook's example model, the levels are named Ad hoc, Planned, Systematic and Optimized. Knowing the levels helps an organization assess its current state and chart a path toward more effective modernization practices.